Filling in a launch checklist for a plant-care advice app, a product manager writes "pick our Claude API plan level" and assigns it to the backend developer. The developer finds that no choice is needed to get placed.

Claude API limits are defined by **usage tier**, the level that determines which spend and rate limits an organization gets. Organizations are placed on a tier automatically, and the placement depends on two things: usage history and account standing. The placement is not permanent, since an organization can move to a higher tier over time as it uses the API.

The checklist item becomes "look up our current tier and plan around it." The tier and its current limits are shown on the Rate limits page of the Claude Console, at `platform.claude.com/spending/rate-limits`.